Enterprise-Managed Authorization, an extension to the Model Context Protocol (MCP), gives employees single sign-on (SSO) for MCP servers. An employee authenticates once with a corporate identity, meaning the same credentials used for email, Slack and other work tools. The organization's identity provider (IdP) then issues tokens that grant access to approved MCP servers, and no additional per-server authorization prompts appear.